Project tags in the Admin API come with no activation step. An eligible Claude Enterprise organization already has access to this beta, which lets its systems put labels such as `cost_code` on claude.ai projects to classify usage and cost. There is no setting to change and no opt-in to complete for that access. The one condition is eligibility itself, since organizations that aren't eligible don't get the feature.